The connectors and repositories that apply to Claude in a Slack channel can differ from what an earlier audit recorded, without anyone editing an attachment. One cause is that the channel was shared with another workspace in an Enterprise Grid. Sharing changes which Claude Tag Bundles apply there, a Bundle being a named set of such access. Anyone who matches Bundle targets to channels with the Claude Tag API (beta, Claude Enterprise organizations only) needs to allow for shared channels.